**Collecting Claude's settings across all Slack channels**

An organization-wide report on Claude's configuration in Slack is built in two passes: workspaces first, then the channels in each workspace, with inherited values requested both times and no page of results skipped. Where a Slack Enterprise Grid is connected, channels stored under the Grid's ID need listing as well. In the beta Claude Tag API for Claude Enterprise organizations, the first pass is List Slack Workspaces and the second is List Slack Channels, each sent with `include_inherited` as `true`.